**Q: The Binder Gauntlet back-test calls its decoys "presumed" non-binders. I take it nobody tested them against PD-L1?**

Right, as far as the authors know. The back-tests page of Anthropic's Binder Gauntlet skill says that, to their knowledge, none of the eleven has been assayed against PD-L1, so "non-binder" is a presumption. The decoys were matched to the formats of the known binders. Seven bind unrelated targets: one caplacizumab single domain, the single-chain Fv brolucizumab, an anti-EGFR adnectin, the anti-HER2 DARPin H10-2-G, the anti-HER2 affibody ZHER2:342, an anti-CTLA-4 anticalin and the de novo interleukin-2 mimetic Neoleukin-2/15. Four are folded proteins with no binding role: Top7, α3D, the protein G B1 domain and ubiquitin.